The Android Reference Map is a file in the Zoom plugin, a Claude plugin for planning, building and debugging Zoom integrations, kept in the `partner-built` folder of the GitHub repository anthropics/knowledge-work-plugins. It belongs to the plugin's contact-center skill, at `partner-built/zoom-plugin/skills/contact-center/android/references/android-reference-map.md`. The map covers the Zoom Contact Center Android SDK, listing its core types, listener types, enums, common methods and deprecation notes. As its primary reference it names https://marketplacefront.zoom.us/sdk/contact/android/index.html.